**Q: New to Claude Code agent teams. How do I make a teammate take on one of my subagent roles? Is there a config file to edit?**

You ask for it in the prompt. With agent teams turned on (they are experimental and need `CLAUDE_CODE_EXPERIMENTAL_AGENT_TEAMS=1`), name the subagent definition when you ask Claude to spawn the teammate:

```text
Spawn a teammate using the security-reviewer agent type to audit the auth module.
```

Claude Code then reads the `security-reviewer` definition and applies parts of it to the new teammate, which is a separate Claude Code session working under the lead session. Leave the team config at `~/.claude/teams/{team-name}/config.json` alone, because it stores runtime state and shouldn't be created or edited by hand.